**`metadata` and its 8-key limit**

`metadata` stores key-value pairs that the user provides for a Claude Managed Agents session. It is an object, it appears among the fields the API returns for the session, and it holds 8 keys at most. The field is also among those that a session update can override, together with `title` and the session-local `agent.tools` and `agent.mcp_servers`. Plan any labeling scheme so that it fits within those 8 keys.